The `jsonwebtoken` package for Node.js is what the Zoom plugin, in Anthropic's knowledge-work-plugins repository, uses to show how to regenerate a Zoom Meeting SDK JWT. Its `jwt.sign()` call signs the payload with the SDK secret. The payload holds `appKey` (the SDK key), `iat` (the current Unix time in seconds), and `exp` and `tokenExp`, each set 7200 seconds ahead, which is 2 hours.

```javascript
const jwt = require('jsonwebtoken');
const token = jwt.sign(
  { 
    appKey: 'YOUR_SDK_KEY',
    iat: Math.floor(Date.now() / 1000),
    exp: Math.floor(Date.now() / 1000) + 7200,  // 2 hours
    tokenExp: Math.floor(Date.now() / 1000) + 7200
  },
  'YOUR_SDK_SECRET'
);
```